Picture a chain three companies long. An API toolkit maker provides Claude-powered email drafting to a CRM company, and the CRM company offers that drafting to the dental-supply dealers who subscribe to it. A dealer asks whether its safety data can be kept in the toolkit maker's bucket too.

The arrangement in question is Enterprise Frontier Safeguards (EFS), in beta for customer traffic on select models. It lets a company approved by Anthropic give its eligible customers supported models while their safety data stays in a bucket that the company or the customer holds.

It reaches one level only. When a platform's customer serves Claude to customers of its own, those second-level customers can't get EFS through the platform. The dealers are the CRM company's customers, so the toolkit maker answers no and shouldn't promise them EFS in contracts or onboarding material.